The C++ `override` keyword is recommended by the Zoom plugin's troubleshooting checklist for anyone implementing event interfaces of the Zoom Meeting SDK for Windows, such as `IAuthServiceEvent` and `IMeetingServiceEvent`. Its role there is to catch signature mismatches. Alongside it, the checklist says to verify that each method signature matches the SDK headers exactly. Both items appear under the "Cannot Instantiate Abstract Class" error in this plugin from Anthropic's knowledge-work-plugins repository.